**Why does my browser agent use far more tokens than the tool definition?**

*I thought the browser use tool's cost was just the ~6,600 tokens for declaring it. My Claude agent takes lots of screenshots and reads long pages, and usage is well above that. What else is counted?*

What you return to Claude counts too. The overhead for declaring `browser_toolset_20260801` covers only the member tool definitions and the tool use system prompt. Tool results consume additional tokens in two forms. Screenshot and zoom images that you send back in tool results are billed as image input. Text results also use tokens, including accessibility trees, page text, and console or network entries. An agent that screenshots often and reads long pages is adding both kinds on top of the definition overhead.